A finance director opens the organization's list of Claude usage reports and cannot find last quarter's report. He fears it was erased and asks the platform administrator to investigate.

The report may only have been archived. Archiving a Smart Report hides it from the organization's default report list, and the Compliance API logs it as a `claude_insights_report_archived` activity. Either an organization admin or the delegate who ran the report, meaning a member allowed to run reports on a limited scope, can be the one who archived it. The administrator queries the feed:

```
GET /v1/compliance/activities?activity_types[]=claude_insights_report_archived
```

She then looks for the entry whose `report_id` matches the missing report, an ID of the form "insr_01HX...". Permanent deletion is a separate activity, `claude_insights_report_deleted`, so an archive event alone does not mean the report is gone.